A warehouse label printer takes its input from Claude and has two fears about thinking. One endpoint cuts replies at the marker `###`, which Claude might jot down while reasoning. Another endpoint needs pure JSON, and stray reasoning would break the parser.

Both Claude API fields involved act outside thinking. `stop_sequences` is matched only outside thinking, so a marker written mid-reasoning doesn't end the response:

```json
{
  "model": "claude-opus-4-8",
  "thinking": {"type": "adaptive"},
  "stop_sequences": ["###"]
}
```

For the second endpoint, `output_config.format` works with thinking. The text block holds only the JSON, and thinking is where Claude works out the answer. The developer can leave thinking on for both endpoints, with no need to choose a rarer marker or strip reasoning from the JSON.